Once a user has subscribed to a Voyage AI embedding model package on AWS Marketplace, the remaining task is to deploy it. For this the Claude Cookbooks embeddings guide recommends working in SageMaker Studio, where the user sets up a JupyterLab space and uploads a provided notebook. That notebook comes from the GitHub repository voyage-ai/voyageai-aws and is named `deploy_voyage_code_2_sagemaker.ipynb`.